`client.with_options(http_client=...)` customizes the HTTP client of the Anthropic Python SDK on a per-request basis. It accepts the same `http_client` argument that the `Anthropic` constructor does, so the value must be an `httpx2` client; one from the separate `httpx` package raises a `TypeError`. Building it with `DefaultHttpxClient` preserves the SDK's default configuration, including timeouts and connection limits.

```python
from anthropic import Anthropic, DefaultHttpxClient

client = Anthropic()

client.with_options(http_client=DefaultHttpxClient(...))
```

The `...` marks the spot for your own settings, such as `proxy`.